**Q: One shared secret for everything would simplify our vault. Can the same key cover Anthropic's analytics APIs and the Compliance API?**

Plan on separate entries. The Compliance API uses different keys from Anthropic's two analytics APIs, which are the Claude Enterprise Analytics API and the Claude Code Analytics API. Provisioning is separate too: each API family is set up on its own, so finishing the setup for one family doesn't take care of the other.

The split follows what the families are for. The analytics APIs return aggregated usage and cost figures, while the Compliance API returns per-event records. For the Compliance side, you enable the API for your organization and then create a Compliance Access Key or an Admin API key. If you need both kinds of data, schedule two provisioning tasks.